`ThinkingConfigAdaptive` and `ThinkingConfigEnabled` are the Anthropic C# SDK's two classes for enabling thinking, and the model generation decides between them. The adaptive class is recommended for Claude 4.6+ models and lets the model decide dynamically when and how much to think. The other class serves older models and takes `BudgetTokens`, which must be at least 1024 and less than `MaxTokens`.

```csharp
// Fragment for a model older than Claude 4.6
MaxTokens = 16000,
Thinking = new ThinkingConfigEnabled { BudgetTokens = 2048 },
```